Pausing, resuming and ending a Zoom Cobrowse SDK session each take one method call on the `ZoomCobrowse` instance, named `cobrowse` below. The Zoom plugin's features reference, in Anthropic's knowledge-work-plugins repository, lists these calls under Session Control. To pause the session, a developer calls `cobrowse.pause()`. To resume it, the call is `cobrowse.resume()`, and ending the session is done with `cobrowse.endSession()`.

```javascript
cobrowse.pause();
cobrowse.resume();
cobrowse.endSession();
```